When the company being modeled is an online seller or a retailer, revenue is considered by product category and by channel. Store count and comparable-store ("comp store") growth come in only if applicable. Inventory turns and working capital, fulfillment costs and customer acquisition round out the list. These are the E-commerce/Retail special considerations in Task 2 of the initiating-coverage skill, an equity-research skill that Anthropic publishes in anthropics/financial-services.